A resuming request, in the Resumable Messages beta of the Claude Messages API, is one that sent a resumption token in order to continue an earlier stream. Its own stream can fail too. The recovery step for that case is to send the request again with the same token. The rule covers only requests that enable Resumable Messages and that sent a token. The token itself comes from the `message_delta` event of a stream that reached `max_tokens` or the server timeout, when that event includes one.